Helen shares a chart page with her marketing team, and one colleague can't save the image from it. An agency partner who has only the public link can't save it either.

The page is a Claude Code artifact, a live page on claude.ai, with a control that uses claude.ai's downloads capability. People in Helen's Team or Enterprise organization can save files from most artifacts she shares with them, even with the **Viewer** role. If someone with that role can't save a file, she can try giving them a higher role, such as **Commenter**, in the share dialog.

The agency partner's case is different. People outside her organization whose only access is a public link can't use the download control on the page.